**The cache is gone when the tests finish**

A firmware team runs a coding agent on Claude Opus 5.6 with prompt caching on the Claude API. The agent launches a lengthy hardware simulation and waits for it to complete. By the time the next request goes out with the results, the cached prompt has expired.

Claude Opus 5.6 can spend a long time running tests, builds, and scripts, so agents like this one can have long waits between requests. When the prompt cache expires during long commands or tests, the recommended pattern is to use the 1-hour cache.

Slow commands are also a separate problem with their own pattern. The application can send a system message reminding the model to make slow commands finish sooner, whenever a command takes longer than 15 seconds, up to once per minute.